**Two lookups during an on-call week**

During her first on-call week at a ticketing startup, a junior site reliability engineer named Mei-Ling is asked to review the Insights data for the team's PlanetScale account. She also keeps running into terms she hasn't met before and has to stop and search the docs. She would like both jobs to be possible from Claude.

Two tools in the PlanetScale connector for Claude match these needs. `planetscale_get_insights` retrieves PlanetScale Insights data, which is one of the kinds of data that the connector gives access to, alongside organizations, databases, branches and schema. `planetscale_search_documentation` searches documentation.

Since both tools belong to one connector, Mei-Ling has a single thing to add. She opens its Claude marketplace listing, claude.com/marketplace/plugins/planetscale-connector, and selects "Add to Claude".